Mei, a university lecturer who sketches course plans on a shared whiteboard, has just added a tool that lets her coding assistant work with those boards. She sees several command names and worries that she must learn which one fits each job.

The Miro plugin for Claude Code doesn't require that. Using it takes three steps. First, Mei connects her Miro workspace. Next, she shares the URL of a board. Then she describes what she needs in natural language, and the right skill loads automatically. A skill here is one of the plugin's task-specific helpers, such as /miro-table for structured tables or /miro-doc for documents on the canvas. The plugin also handles authentication, permissions and board formatting automatically. To get an overview of a course plan, she could type "Summarize the board [board URL]" with her link filled in.